**Cap minus headroom**

A client-side image cap removes images from user turns when their number passes a limit. On Claude API models with preserved thinking, such as Claude Fable 5.2, each crossing is an edit to history and costs the reasoning after it. Two design rules make crossings infrequent. What gets stripped is a deterministic function of the append-only history, and stripping goes down to the cap minus a headroom, so it happens once every N images, not on every request. Headroom lowers the frequency of the loss without eliminating it.